"Use App on Device" is a feature flag in a Zoom app's settings that enables Zoom's Device Authorization Flow, the OAuth flow in which a device without a browser shows a short code and the user authorizes on a separate device. The OAuth flows guide of the partner-built Zoom plugin, in the anthropics/knowledge-work-plugins repository, lists turning this flag on as a requirement among its warnings for the flow.